If an end customer opens their link to Anthropic's Verification Portal, closes the tab and comes back before expiry, the same URL still opens. Should your platform request another link for that user profile in the meantime, it gets a fresh one, and the earlier link isn't canceled by that request. Both behaviors apply to enrollment links, the URLs that Claude API developers create so end customers can link a user profile to their Anthropic organization.